Changing the configuration of an existing cron-scheduled deployment in Claude Managed Agents (beta) is done with a `POST` to that deployment's own path, `/v1/deployments/{deployment_id}`; the operation is named UpdateDeployment. Making a new deployment uses the same HTTP method on the collection path `/v1/deployments`, and that operation is CreateDeployment. In the Python and TypeScript SDKs, the matching methods are `client.beta.deployments.update` and `client.beta.deployments.create`.